**Why a second policy's deny rules don't reach a Claude apps gateway user**

A developer who belongs to two identity provider groups, each with its own role policy, gets just the policy listed earlier. Deny rules in the later one are ignored. This is the default of the Claude apps gateway: it checks policies in order, takes the first match, and merges it onto the `match: {}` catch-all base. The policies, matched by group or email domain, live in the `managed` block of `gateway.yaml`. Applying all matching policies takes `policy_mode: layered`, available when every gateway replica runs Claude Code v2.1.316 or later.